**We rotate buckets fairly often on one Workspace. I figured the attach limit only counts what's attached right now, so detaching old ones frees up room. Does it?**

Detaching alone does not free a slot. In the Claude API's beta External Storage feature, where you register buckets from your own cloud account, a Workspace can have at most 100 different External Storage resources attached over its lifetime. Storage that you have detached keeps counting toward those 100 until it is deleted. Once the Workspace has reached the limit, the API returns HTTP 400 with the code `storage_attach_limit_reached`.